**A teammate says automatic caching and hand-placed markers are either/or on the Claude API. True?**

No. One request can carry the top-level `cache_control` field (automatic caching) and explicit `cache_control` markers on individual content blocks, and the two work together. Two combinations are documented as returning a 400 error:

1. Explicit markers already fill all 4 breakpoint slots, so the automatic breakpoint, which needs a slot of its own, has none left.
2. The last block has an explicit marker whose TTL (cache lifetime) doesn't match the TTL on the top-level field, such as `ttl: "1h"` on one and the 5-minute default on the other.

A matching TTL on that last-block marker is accepted and simply leaves automatic caching with nothing to do. The top-level field also requires a model and platform that support automatic caching.